**Q: In the code-migration-kit's toml run, one port deleted a dead flatten loop. That's harmless cleanup, right?**

No, because the loop wasn't truly dead. The run1-toml example in Anthropic's code-migration-kit-with-claude-code was the kit's first dogfood run, porting toml 0.10.2's `encoder.py` from Python to TypeScript. Its difference report compared Translation A, which followed the migration rulebook, with Translation B, a scratch baseline.

Row 10 covers the flatten loop in `TomlArraySeparatorEncoder.dump_list` (py:257-265). A ported it 1:1, while B replaced it with a plain single-pass loop. In Python, a subclass may legally override `dump_value` to return an array, and the loop consumes that array. B's removal foreclosed this case, so the report's verdict was "rulebook right".